**A museum guide that both answers and books**

A museum's visitor app does two things with Claude. It shows an exhibit summary in a card with fixed fields, and it calls a `book_tour` function. The developer finds stray prose in the card data and ticket counts written as words in the function call.

Structured outputs in the Claude API consist of two features, one for each symptom. JSON outputs, set with `output_config.format`, control the format of Claude's reply, so they suit the card that code parses. Strict tool use, set with `strict: true` on the tool, holds the tool's inputs to its schema:

```json
{
  "name": "book_tour",
  "description": "Call this when a visitor asks to reserve tour places",
  "strict": true,
  "input_schema": {
    "type": "object",
    "properties": {"tickets": {"type": "integer"}},
    "required": ["tickets"],
    "additionalProperties": false
  }
}
```

CMEK organizations can use neither feature with Claude Fable or Claude Mythos models.